A chief operating officer at a regional logistics firm has been asked by her board where automated assistants could pay off first. She has a dozen departments and no clear sense of which one to start with.

Chapter 2 of Anthropic's guide "Building effective AI agents," titled "Common use cases and applications for AI agents," is written for this decision. It surveys organizations that have deployed Claude-powered agents in coding, data analysis, customer support and operations, legal work, marketing and financial services. The guide's reasoning is that real implementations reveal patterns, and those patterns can guide strategy and point to an organization's highest-impact opportunities.

She can compare her own departments with the examples, such as Intercom in support, Grafana in data analysis and Inscribe in fraud review, and look for the closest match.